The proxy that Amara built for her fintech startup drops request and response fields it doesn't recognize and rewrites IDs to its own format. The company is about to let its model provider review risky actions from the desktop app, and she has to work out what must pass through untouched.

For server-side Auto mode checks in Claude Desktop on third-party (3P), controlled by `inferenceGatewayAutoModeServerChecks` since version 4.16336.0, the LLM gateway has two duties. On the way out, it forwards both the `anthropic-beta` value and `safeguards`, the session details such as rules, folder paths and a user name. On the way back, it returns `safeguard_results` and tool-use IDs. All four must remain unchanged, so Amara exempts them from filtering and rewriting. A built-in check of risky actions exists until Anthropic ends it, and without that check a dropped result can block safe actions.